An admin panel for a translation agency's workbench has a dropdown of Claude models and a badge meaning "discounted retry after refusal." The developer filled in the badges by assuming that matching version numbers behave alike, so Claude Opus 5.6 and Claude Sonnet 5.6 both got one. The workbench runs on Microsoft Foundry (hosted on Azure).

One badge is wrong. The discount is fallback credit, a beta Messages API feature that spares a retry on another model from paying to cache the conversation twice. On Microsoft Foundry (hosted on Azure), the Opus models listed for it are Claude Opus 5.5 and Claude Opus 5; Claude Opus 5.6 isn't among them. The Sonnet models listed are Claude Sonnet 5.6 and Claude Sonnet 5.5.

Using the credit takes a beta header such as `fallback-credit-2026-07-01` and the refusal's `fallback_credit_token` on the retry.